A bicycle retailer is rebranding, and Tomás, the contractor who maintains its shopping assistant, has been asked to give the bot a new name and a warmer tone. He wants to know whether he can make the edit without disturbing prompt caching. He cannot. In the reference code of Anthropic's `anthropics/commerce-agents` repository, `BaseAgentConfig` (in `commerce_common/config.py`) has five fields that are prompt bytes, values rendered into the static system text or the tool list: `brand_name`, `assistant_name`, `brand_voice`, `enable_web_search` and `close_on_presentation`. The repository's commerce-prompt-caching skill treats a change to any of them as a redeploy that misses the cache on the next request. Tomás's rename touches `assistant_name` and his tone change touches `brand_voice`, so both go out as a redeploy, and he should expect that miss.